Reviewing a pull request at a wedding planning marketplace, an engineer spots a Python job that changes only the repositories Claude may read from Slack. She worries that it will wipe the ones Claude may write to, since the job never mentions them.

It won't. The job calls the update method for a Claude Tag Bundle, which grants GitHub access wherever it is attached in Slack. The method accepts `repositories` and `read_only_repositories`, and a list that isn't sent is kept:

```python
client = anthropic.Anthropic()

result = client.beta.organization.claude_tag.bundles.repositories.update(
    "capp_011CZkZjLP1cWxj5EtMmdgbq",
    read_only_repositories=["acme/docs", "acme/vendor-specs"],
)
```

The thing to check is the list that is sent. It replaces the stored read-only list in full, so any current entry missing from it is removed. The call is part of the Claude Tag API, a beta (header `experimental-claude-tag-2026-10-21`) for Claude Enterprise organizations only.